# Troubleshooting: an Action did something unexpected in the Claude Agent SDK email-agent demo

**Applies to:** Actions (one-click chat operations) under Actions Specification (v2) in the email-agent demo of anthropics/claude-agent-sdk-demos, written in TypeScript.

**Symptom.** A user clicked an Action button, and the outcome failed, was slow or did not match the button text.

**Background.** A click executes code directly with all parameters pre-filled, and that code can use email operations, AI and external APIs. Every execution is logged for auditing and debugging, so the record of the click is the place to begin.

**Find the log.** Execution logs are JSONL and live in `agent/custom_scripts/.logs/actions/`. Each record follows the `ActionLogEntry` type from `agent/custom_scripts/types.ts`:

```typescript
export interface ActionLogEntry {
  timestamp: string;
  instanceId: string;
  templateId: string;
  sessionId: string;
  params: Record<string, any>;
  result: ActionResult;
  duration: number; // milliseconds
  error?: string;
}
```

**Read it.** Match the entry by `sessionId` and `timestamp`. Check `error`, which is optional and may be absent, and then `result`, the value describing the handler's outcome. Read `duration` as milliseconds.

**Compare with the button.** The button came from an `ActionInstance`, which the agent created in conversation by supplying parameters to a template. The instance holds `instanceId`, `templateId`, `label`, `params`, `sessionId` and `createdAt`, and optionally `description` and a `style` of `"primary"`, `"secondary"` or `"danger"`. The agent-generated `label` is the text shown, while `params` is what the handler receives, so check the logged `params` against what the label promised.

**Open the code.** If the parameters are right, use `templateId` to identify the template among the files in `agent/custom_scripts/actions/`, for example `forward-bugs-to-engineering.ts`, and inspect its handler.